For someone who wants Claude Code to look different in the Claude desktop app, the Claude marketplace lists a plugin with two routes. One route is a ready-made look, chosen from 39 themes with moving backgrounds. The other is a custom design built from the person's own colors, logo, sound, buttons and links. That plugin is called Modify Your Claude Code Desktop by MakeBox.